A tutoring app for chemistry students calls Claude Opus 5 in two ways. Its live chat shows answers word by word, and its worksheet generator waits for a complete reply. The developer wants refused requests retried on another model in both places and wonders whether each needs a separate mechanism.

One mechanism covers both. Server-side fallback, a Claude API beta in which the API reruns a request on another model after a safety classifier refuses it, supports streaming and non-streaming requests alike. Each call carries the `fallbacks` field and the `server-side-fallback-2026-07-01` beta header.

Streaming has some caveats. A stream's total output can exceed `max_tokens`, because that value limits each attempt separately. The tool runner works with `fallbacks` when it doesn't stream, but a stream can fail after a fallback. Batch processing doesn't accept `fallbacks`, so worksheets sent as a batch couldn't use it.